**Q: Which situations fall outside the normal enrollment-link flow for customer ZDR?**

A: On Claude Platform, the flow where end customers apply to Anthropic for zero data retention (ZDR) has a few offshoots. If you use a cloud platform, or your end users can't direct or prompt the model, your case takes a different route, so read Anthropic's guidance for that case first. A customer who wants Enterprise Frontier Safeguards in addition to ZDR is handled in two parts: ZDR still goes through the end-customer application path, and Enterprise Frontier Safeguards goes through its own onboarding process for customers who apply to Anthropic. Vendors that check and mark end customers themselves also follow a separate route.